**Who runs the function when Claude asks for a tool?**

A user asks for the current time, and an application built on the Claude API has a custom function that can supply it. Claude requests the call but does not execute the function. Running it is the application's job, and so is returning the output in a follow-up request. Once the output arrives, Claude writes a final, natural-sounding answer that includes it. This sequence of request, execution by your code, returned result and final message is the Claude API's tool use workflow.